Separate configurations for Claude, Claude Code, and Cowork aren't needed when an Enterprise organization wants policy checks everywhere. One setup applies organization-wide to those products and more, and tool calls that come through skills, plugins, and connected tools fall within it too. The feature is inference hooks; for its server to receive tool calls before they run, "Validate tool calls" must be turned on.